Platforms differ in how many APIs carry automatic context summarization. The Claude API, Claude Platform on AWS and Claude Models on Google Cloud (Anthropic managed) list both the Messages API and Managed Agents. By contrast, the Google-managed Google Cloud offering and the two Microsoft Foundry variants, hosted on Anthropic and hosted on Azure, show the Messages API alone. In each of those three cases the entry is marked beta, and the feature it refers to is threshold compaction.